**`ant` CLI installation**

The `ant` CLI ships a prebuilt worker for Claude Managed Agents self-hosted sandboxes (beta). It installs in any of three ways:

```bash
# macOS, Linux, WSL
curl -fsSL https://platform.claude.com/install/ant.sh | sh

# macOS with Homebrew
brew install anthropics/tap/ant

# from source
go install github.com/anthropics/anthropic-cli/v2/cmd/ant@latest
```

The `go install` route requires Go 1.26.11 or later and puts the binary in `$(go env GOPATH)/bin`, which must be on your `PATH`. Run `ant --version` to check the installation.